**/brief-section-drafter**

`/brief-section-drafter` is a skill included in the Litigation Legal plugin, which legal teams use in Claude Cowork. It drafts one section of a brief in the house style and keeps it consistent with the case theory. In its output, every fact is cited, every case is checked and every argument is tied to the theory.